A fixed reasoning budget, chosen by the platform and closed to developer changes, is what an agent gets when it runs on a Claude 4.5 model in Managed Agents. The developer does not have to request thinking, since the service activates it without being asked. Trying to raise the budget for hard tasks or trim it for simple ones is not an option, and effort is the setting that Managed Agents points to instead. This budget-based mode is called manual thinking, and Managed Agents applies it to Claude 4.5 models.